Every evening, Kenji's data pipeline leaves a scratch folder full of exports. He asks Claude Code, with the PowerShell tool enabled, to empty it. The session is in auto mode, where a classifier model reviews actions in his place, so he expects the harmless cleanup to be approved. Claude tries this command and it is denied at once:

```powershell
Remove-Item $dir/*
```

The trailing wildcard is the cause. Claude Code denies `Remove-Item` when the target is a bare `*` or ends in `/*` or `\*`, and that includes a glob under a shell variable, as in `$dir/*`. The denial holds in every permission mode and comes with no prompt. It also happens before the classifier sees the command, so the classifier has no chance to approve it. Kenji can have Claude name its targets without the trailing wildcard, or empty the folder himself.